A software architect plans to hand a model a very large body of code and documentation and ask for a long written result. Before designing the job, she needs two numbers: how much material fits, and how long a reply can be.

For Claude Fable 5.2, the context window is 1M tokens and the maximum output is 128K tokens. Tokens are the units in which a model counts text. The context window is the amount of text the model can work with at once, and max output tokens is the ceiling on what it generates in a response. She should size her material against the 1M figure and her expected result against the 128K figure. Anthropic positions Fable 5.2, called as `claude-fable-5-2`, for the hardest, longest-running technical work.